For a homework tutor that must read linked articles and check calculations by running code, a two-person startup has begun budgeting time to build a page fetcher and a code runner. Neither is necessary.

The Claude API has server-executed tools, for which Anthropic runs the code. There are four: `web_search`, `web_fetch`, `code_execution` and `tool_search`. The tutor's needs map to `web_fetch` for the articles and `code_execution` for the calculations.

The developers enable each tool in the request, and the server handles everything else. This differs from client-executed tools, where the application runs the operation and reports the output in a `tool_result` block. For these four tools the application never constructs a `tool_result` block.